Mei is a freelance game developer who uses Claude Code directly with the Claude API. She prefers that her tools not report how she uses them, and she wants to stop only that reporting without changing anything else she relies on.

What she wants to stop is Claude Code's usage metrics, which cover latency, reliability and usage patterns and never include code, prompts or file paths. On the Claude API these metrics are on by default. Mei turns them off with one environment variable:

```
DISABLE_TELEMETRY=1
```

She can set it in her environment or check it into `settings.json`. Error reports are a different kind of telemetry with a separate opt-out, `DISABLE_ERROR_REPORTING=1`. Before setting `DISABLE_TELEMETRY`, Mei should know that it also disables feature-flag evaluation, which can make Remote Control unavailable.